During code review of a Java service that uses the Claude Message Batches API, one line deserves a second look: the test for a completed batch. If it treats the status as a Java enum, it should be rewritten, since the Anthropic Java SDK models the status as a class and calls for `equals`.

```java
if (batch.processingStatus().equals(MessageBatch.ProcessingStatus.ENDED)) {
    System.out.println(batch.id() + " has ended");
}
```

The class in question is `MessageBatch.ProcessingStatus`, returned by `processingStatus()` on a `MessageBatch`.